**Q: I've been logged in to claude.ai for ages, went to edit my two-step settings, and got "For your security, sign in again to change this setting." Is something broken?**

Nothing is broken. Claude only lets you set up, change, or turn off two-step verification by text message shortly after you sign in. Log out, sign in again, and head straight to Settings > Account.

Check one thing before you do. If two-step verification is already on, getting back in requires a code texted to your phone. If you can't receive texts at that number, don't log out and don't click "Sign in again."